Rosa Delgado manages Macs and Windows laptops for a regional insurer. She has typed her company's configuration endpoint and identity-provider details into Claude Desktop, and she wants proof that they work before pushing anything to hundreds of machines.

Claude Desktop lets her check a bootstrap server, the HTTPS endpoint that returns each user's configuration, from the screen she filled in. Her setup uses a separate identity provider with PKCE, so on the **Bootstrap config URL** card in the **Source** section she clicks **Sign in**, which tests the values she typed. After she authenticates, the card lists the keys her server supplied. She then clicks **Export** and picks the format her MDM expects, such as `.mobileconfig` or `.reg`.

ADMX works differently. An ADMX template carries no values, so if she chooses it, she enters the values in her management console.